**Q: What situations justify building against the project and tag breakdowns in the Usage and Cost Analytics API?**

Four cases fit well for a Claude Enterprise organization. The first is chargeback: you bill the work done in claude.ai projects to a cost center, a client-matter number, or some other code, recorded as a project tag (a key and value label on the project). The second is finding out which projects are the most expensive. The third is pulling figures for a single project or a single code. The fourth is feeding per-project usage and cost into systems that you run yourself. These reports by project and project tag are a beta feature, with the header `analytics-usage-cost-2026-08-24`.